**The total and the "Amount due" differ on our Claude Team plan invoice. Which figure was actually charged to our payment method?**

The "Amount due" figure. On an invoice for a Claude Team plan purchased directly on the web, "Amount due" is the invoice total minus any applied balance, and that is what your organization's payment method was charged.

An applied balance is credit that was already on your organization's account, from a credit note or an earlier overpayment, and was used toward this invoice. As an illustration with made-up numbers, an invoice total of $500 with a $40 applied balance leaves an amount due of $460. When you reconcile against your payment records, match the "Amount due" line.